# Is anyone watching? A decision guide for Claude Fable 5.2 agents

The instructions that suit a Claude Fable 5.2 agent depend on whether a person follows along while it works.

**A person is directly in the loop.** Add system prompt text that asks for an opening line, brief updates, and a closing recap. To raise the number of updates, combine it with a reminder that your agent code appends after several silent tool-calling steps, on platforms that support mid-conversation system messages. Runs of several tool calls between updates still occur with both in place.

**Nobody needs frequent updates.** Anthropic recommends Claude Fable 5.2 for this kind of work, because the model does well on long-running asynchronous tasks. An overnight dependency upgrade is one example. For such a job, check the agent's context for instructions that would halt it without need:

1. Memory notes. Delete an old line such as "never retry" once it stops being relevant, since the model keeps following it.
2. Routine steps. List the ones that need no approval, such as rerunning the test suite. A general invitation to act more freely is too vague.
3. Stopping conditions. "Stop and review at the first error" can block autonomous work, so remove or narrow it if you don't need it.

**The agent should stay responsible for a sensitive action.** Claude Fable 5.2 reads an instruction containing "never" as absolute. If cleanup is part of the job, write "ask for approval before deleting files" in place of "never delete files".

**The action is risky or irreversible.** Keep a confirmation step of your own, whether or not the run is attended.

Apply system prompt edits and note removals to new conversations only. Resuming a stored conversation after changing `system`, `tools`, or an earlier message can produce a 400 error on Claude Fable 5.2.